Provider and deployer are two of the six EU AI Act roles in the ai-inventory skill of Anthropic's ai-governance-legal plugin (claude-for-legal repository). By the skill's test, a provider develops an AI system, or has it developed, and places it on the EU market or puts it into service under its own name or trademark. A deployer uses the system under its own authority, not for personal non-professional use. The skill describes deployer as "Most common inside companies," and it leaves verification against current AI Act text to the lawyer.